# Questions and answers on the Zoom Cobrowse two-roles pattern

These entries cover the "Two Roles Pattern" guide in the cobrowse-sdk skill of the partner-built Zoom plugin, which lives in Anthropic's knowledge-work-plugins repository on GitHub.

**I'm new to Zoom Cobrowse. How does it tell the customer apart from the agent?**

It uses a value called `role_type`, and there are two roles. The cobrowse-sdk skill in the partner-built Zoom plugin, part of Anthropic's knowledge-work-plugins repository, defines `role_type=1` as the customer session and `role_type=2` as the agent session. The numbers carry through to the tokens: a customer token has `role_type=1`, and an agent token has `role_type=2`. An easy way to keep them straight is that the customer's token is usually created first, which matches its lower number.

**We planned to issue one JWT for both sides and generate it in the browser to save a backend call. Is that fine for Zoom Cobrowse?**

That plan goes against the advice on both counts. The Zoom plugin's Cobrowse SDK "Two Roles Pattern" guide says: "Use separate JWTs for each role and keep token generation on the server." A JWT here is the token that a participant presents for their role. The customer therefore gets one JWT with `role_type=1`, the agent gets a different one with `role_type=2`, and your server produces both of them.

**What do I need to create for a Zoom Cobrowse session, and in what order?**

Three objects. The Zoom plugin's Cobrowse "Two Roles Pattern" guide says that most real implementations create them in this sequence:

1. A customer session record, held on the server.
2. A customer token, with `role_type=1`.
3. An agent token, with `role_type=2`.

The guide presents this as what usually happens in real implementations. The agent token sits at the end of the list, and it is created after the session's PIN has been validated.

**I'm sketching the server-side record for a Cobrowse customer session. As I understand it, I need an ID, a PIN, a status and an expiry. Have I got that right?**

Yes, those are the four items. In the usual Zoom Cobrowse two-roles pattern described by the Zoom plugin's guide, the customer session record lives on the server and holds a `session_id`, a generated PIN, a status and an expiry timestamp. The status takes one of two values, `active` or `revoked`. This record is normally the first object created, ahead of the customer token and the agent token.

**Customer token in Zoom Cobrowse: who uses it, and for what?**

The customer browser SDK uses it, and the purpose is to start or share the session. This is the token with `role_type=1`, the value that marks the customer role in Zoom Cobrowse. According to the Zoom plugin's "Two Roles Pattern" guide, it is usually the second object created, after the server-side customer session record. In the backend layout that the guide recommends, `POST /api/customer/start` creates it along with the session and the PIN.

**I assumed the agent's token gets made at the same moment as the customer's, and that it only works with the agent desk iframe. Is that how Zoom Cobrowse does it?**

Neither assumption matches the Zoom plugin's Cobrowse guide. The agent token, the one with `role_type=2`, is created after PIN validation, so it comes later than the customer token. Its use is also wider than you describe: it loads either the agent desk iframe or a custom agent UI. In the guide's recommended endpoints, `POST /api/agent/connect` validates the PIN and then issues this token.

**So my backend stores a PIN before the Cobrowse session starts, and the customer SDK reports a PIN as well. Which one am I supposed to give the agent?**

Give the agent the one from the SDK. The Zoom plugin's Cobrowse guide says that in practice the PIN to hand to agents is the value emitted by this customer SDK event:

```
session.on("pincode_updated", ...)
```

The guide also warns against relying on placeholder or provisional PIN values from pre-start backend records in user-facing flows. Listen for `pincode_updated` and use its value wherever a person will see or use the PIN.

**My plan is to show a single code on screen labeled something like "Support PIN" and put that same code in the link I send to the agent. Does that match recommended practice for Zoom Cobrowse?**

It does. The Zoom plugin's Cobrowse "Two Roles Pattern" guide says to always show one clearly labeled PIN in the UI, and "Support PIN" is the example label that it gives. It also says to reuse that same value in agent links. Check that the value you display is the one emitted by the customer SDK's `pincode_updated` event, since the guide treats that as the PIN for agents.

**I've built plenty of session backends. What route layout does the Zoom plugin suggest for Cobrowse?**

The Zoom plugin's Cobrowse guide recommends splitting the backend into four endpoints:

- `POST /api/customer/start` creates the session, the customer token and the PIN.
- `POST /api/agent/connect` validates the PIN and issues the agent token.
- `POST /api/session/revoke` ends the session.
- `GET /api/session/list` gives operational visibility.

The first two map onto the two roles, with the customer token (`role_type=1`) coming from the start route and the agent token (`role_type=2`) coming from the connect route. Only the list endpoint uses GET.